A spreadsheet add-in keeps one flag per model called "can skip reasoning," and its developer can't decide what to store for Claude Sonnet 5.5. One flag is too few, because the Claude Models API reports two separate thinking capabilities, and this model answers them differently:

- `thinking.types.between_tools.supported` is `true`. Claude Sonnet 5.5 accepts `thinking: {type: "between_tools"}`, which turns off up-front thinking.
- `thinking.types.disabled.supported` is `false`. Claude Sonnet 5.5 rejects `thinking: {type: "disabled"}`, the setting that turns thinking off, with a 400 error.

The add-in should read both values from the model's `capabilities` object and send `"between_tools"`, never `"disabled"`, to Claude Sonnet 5.5. Even that request can be rejected for another reason, such as an effort level the model doesn't allow with `"between_tools"`.